**How to finish an AI diligence statement drafted with an AI tool**

An AI diligence statement acknowledges the role AI played in a piece of work and commits the author to taking responsibility for the result. Any AI tool, including Claude, can help draft one. After you have described the project and refined the first draft, two steps remain.

**Adapt it for the audience.** Readers need different amounts of detail, so ask the tool for more than one version:

> Can you create two versions of this AI diligence statement? One for the full internal report (2-3 paragraphs with specific details about the review process) and one shorter version for the executive summary slide deck (2-3 sentences that capture the essentials).

**Verify the statement itself.** This last step is easy to skip. The statement makes a claim about your process, so it has to be accurate. If the draft says you "verified all citations," make sure you did. If it says you "cross-referenced with primary sources," confirm that this is what happened, and correct any line that does not match.

On the next project you can keep the same structure, but write the content fresh. Treat the structure as a template and fill in what AI did, what you reviewed, and what you changed on that particular job. Generic text pasted from an earlier report offers very little value, because it does not describe the process you actually followed.

Specificity also affects how readers receive the work. In most cases a detailed statement raises credibility: it shows that you thought about your process, checked the output, and trust the result enough to say exactly how it was made. Trust erodes when disclosure is vague or missing, particularly if someone finds out later that AI was involved.